# Troubleshooting Config in the Claude for Government admin portal

These entries cover questions that come up when product settings are managed both for a tenant and for the organizations inside it. Each level has its own Config page in the Claude for Government admin portal.

**An organization reports that it can't change a setting.**
Check whether the setting is locked at the tenant level. Tenant administrators are able to lock settings on the tenant-level Config page, and the purpose of a lock is to stop organizations in the tenant from changing that setting. The tenant-level page is at **Settings > Config** in the tenant view of the admin portal.

**A tenant administrator needs to work on one organization's Config page.**
The tenant view shows the tenant's page, so a change of view is required. Select **Switch to org view**, pick the organization, then go to **Settings > Config**. From there the tenant administrator acts on that organization's behalf.

**An administrator expects the tenant page to hold extra settings.**
It doesn't. The tenant level and the organization level offer the same list of settings, and the Config page operates the same way at both.

**An administrator isn't sure which Config page is open.**
The settings list won't answer this, because it is the same at each level. What distinguishes the pages is the view they were opened from: the tenant view leads to the tenant's page, and org view leads to the page of the organization that was chosen.